**Channels in Claude Code**

Channels is the Claude Code feature for pushing external events into a session. CI results and chat messages are examples of such events. It is distinct from cross-session messaging, where the content is a piece of text that Claude in one Claude Code session writes to another session. The origin of the message separates the two features: Channels brings in events from outside, and cross-session messaging carries text written by Claude in another of the user's sessions.